Timothy Addison, Engineering Org Chief of Staff at StubHub, compared the company's Claude-powered chatbot with the support process that came before it. In Anthropic's StubHub case study he said: "Our chatbot helps customers track orders, get event updates, and access tickets before events. These tasks previously took 20 minutes and required multiple calls."